A compilation timeout acts as the final limit on schema complexity in Claude structured outputs. The Claude API enforces it at 180 seconds. A schema can clear the explicit check, which allows 256 tools with `strict: true` per request, and still reach the timeout if its compiled result is very large. The correction is the same one used for the 400 error `Schema is too complex for compilation.`: make the schema less complex. Some rules and limits differ on Claude 5.5 and earlier models.